**An approval request caused by a gateway's managed settings**

People who use Claude Code through a gateway may be asked to approve something that the gateway's managed settings switched on. One such approval request was added on December 18, 2026, in Claude Code 2.1.353. It was triggered when those managed settings turned on the sandbox setting named `sandbox.autoAllowBashIfSandboxed`.